# Reading a Minimal Managed Agents Turn in Rust, Line by Line

The listing below drives one turn of a Claude Managed Agents session with the Rust SDK. Managed Agents is a beta feature, so its methods sit under `client.beta()` and add their beta header themselves. Tool handling is left out to keep the skeleton visible.

```rust
use anthropic::types::beta::sessions::events::{
    BetaManagedAgentsAgentMessageContentBlock as Block, BetaManagedAgentsEventParams as UserEvent,
    BetaManagedAgentsStreamSessionEvents as Event, EventSendParams,
};

let events = client.beta().sessions().events();
let send = |event: UserEvent| {
    events.send(EventSendParams::builder().session_id(&session.id).events([event]).build())
};

let mut stream = events.stream(&session.id).await?;
send(UserEvent::user_message("Draft a changelog entry for version 2.1")).await?;

while let Some(event) = stream.try_next().await? {
    match event {
        Event::AgentMessage(message) => {
            for block in message.content {
                if let Block::Text(block) = block {
                    println!("{}", block.text);
                }
            }
        }
        Event::SessionStatusIdle(idle) => {
            if idle.stop_reason.kind() != "requires_action" {
                break;
            }
        }
        Event::SessionStatusTerminated(_) => break,
        _ => {}
    }
}
```

**The closure.** `send` wraps a single event in `EventSendParams` along with the session's ID, so every later outbound event takes one line. Each call has to be awaited with `.await?`.

**The two lines before the loop.** Their order matters. A stream carries only the events that happen after it opens, so the code subscribes first and sends the prompt second. Swapping them can lose events.

**The message arm.** `message.content` is a list of content blocks, not a string. The agent's words are in the `text` field of each `Text` block, and the `if let` passes over any other variant.

**The exits.** Two events end a turn: a terminated status, and an idle status whose stop reason is anything except `"requires_action"`. When an idle event does carry `"requires_action"`, the turn is still in progress and the loop must go on reading.